Why might two Claude API requests begin responding after different delays? If they use different models, each has its own model-dependent floor. If they use the same model, they may differ in how much of the prompt is uncached, since that part takes time to read. A minimum set by the model plus reading time for uncached prompt content together make up the measure known as time to first token (TTFT).